A hotel back-office bot updates room rates in a desktop property manager. Claude asks for three actions in one turn, and the developer plans to report each outcome in its own message as it finishes. The computer use tool (`computer_toolset_20260801`) on the Claude API expects a different arrangement: one `tool_result` block for each `tool_use` block, all placed in the next `user` message.

Pairing is by identifier. Each result's `tool_use_id` repeats the `id` of the call it answers. For a click whose `id` is `toolu_01HqCF3nJ4Vzr8sTkPZ2wxYA`, the result is:

```json
{
  "type": "tool_result",
  "tool_use_id": "toolu_01HqCF3nJ4Vzr8sTkPZ2wxYA",
  "toolset_name": "computer",
  "content": [{ "type": "text", "text": "OK" }]
}
```

The bot should collect all three results in a list as the actions run, then send that list as the `content` of a single `user` message.